An agent on Claude Mythos 5.2 can stop returning preserved-thinking errors while still losing its earlier reasoning, with no failed request to reveal it. This happens when the harness keeps editing earlier turns, the system prompt or the tools, and has opted in to letting the Claude API throw away `thinking` blocks that no longer match rather than return the default 400. Only the symptom has gone, so this opt-in behavior, `drop_block`, does not count as a fix.